How far back should a polling job look? A developer at a bicycle-rental company pulls records of Anthropic staff viewing her support bot's data, and her job treats each day as final at midnight. She also counts coverage from the exact minute a workspace's settings changed.

Both assumptions conflict with how Access Transparency on Claude Platform is timed. Two separate delays apply:

* **Start of recording:** after Access Transparency turns on, it begins recording within 2 hours.
* **Delivery:** an `anthropic_access` event can reach the Compliance API Activity Feed up to 2 business days after the access that it describes.

Her job should treat the first 2 hours after activation as possibly unrecorded, and it should regard a day as incomplete until 2 business days have passed. The delivery window is counted in business days, not in calendar days.